**Comparing the Crypto, Event and Futures Tools in the Webull Plugin for Claude**

The Webull plugin, offered in the Claude marketplace on claude.com, links a Webull account to Claude so that the account holder can explore global financial markets by conversing naturally. Among its named tools are three families that each share a prefix: `get_crypto_`, `get_event_` and `get_futures_`. Setting them side by side shows which name endings recur.

| Ending | Crypto | Event | Futures |
|---|---|---|---|
| bars | `get_crypto_bars` | `get_event_bars` | `get_futures_bars` |
| instruments | `get_crypto_instruments` | `get_event_instruments` | `get_futures_instruments` |
| snapshot | `get_crypto_snapshot` | `get_event_snapshot` | |
| depth | | `get_event_depth` | `get_futures_depth` |

Two endings, bars and instruments, occur in all three families. The snapshot ending is shared by the crypto and event tools named here, while depth is shared by the event and futures tools.

The three crypto tools all fit in the table. The event family has four further names that fall outside it: `get_event_categories`, `get_event_events`, `get_event_series` and `get_event_tick`. Adding these to the four in the table gives eight event tools, which makes events the largest of the three groups compared here.

The futures family has one name outside the table, `get_futures_footprint`. Together with the bars, depth and instruments tools, it brings the futures tools named here to four.